**Redirected to a tunnel hostname that never opens**

A member starts signing in to a connector behind a Claude Enterprise MCP tunnel and is sent to a tunnel address the browser can't load. The cure is a sign-in URL that members' browsers can actually open. Choose how Claude finds the OAuth endpoints and follow that method. Where the method is a Tunnel OAuth configuration, enter the sign-in URL in **Authorization endpoint**.